A translation agency keeps its glossary plugins together in one hand-managed collection, but the new terminology plugin that a developer uploaded ended up in the library marketplace.

That is what the Plugins API for Claude Enterprise does when the create request names no destination: `POST /v1/organizations/plugins` without `marketplace_id` uses the library marketplace. To target a particular collection, the developer looks up its ID first:

```
GET /v1/organizations/plugin_marketplaces?owner_type=organization&source=manual
```

The two filters narrow the list to organization-owned `manual` marketplaces, which matters because a marketplace synchronized from Git accepts no uploads. The chosen marketplace's ID then goes in `marketplace_id` on `POST /v1/organizations/plugins`. The lookup works with an Enterprise Admin API key holding `read:plugins`, and the upload uses `write:plugins`.